**I'm new to this. A coworker told me that if I just start Claude Code in my editor's built-in terminal, it installs the IDE extension for me. Is that right?**

That describes older behavior. Claude Code 2.1.318 changed it: when started in an IDE terminal, Claude Code no longer installs the IDE extension, and it no longer updates it either. You have two other routes. One is to open a terminal outside the editor, start Claude Code there and run the `/ide` command. The other is to use your editor's extensions view. Either replaces the install or update that starting in the IDE terminal used to trigger.